**Questions and answers about Subtotal: For Brands**

**Where does the data come from?**
It comes from consumers. Subtotal links brands to verified purchase history that shoppers choose to share from their retailer accounts. Amazon, Walmart and Target are examples of such retailers.

**What is Subtotal: For Brands?**
It is a plugin in the Claude marketplace that brings that purchase data into Claude, where a brand's teams can ask about it in plain English.

**Does it only answer questions?**
No. A user can also manage product groups, Link tokens, webhooks, flows and team invites, and can disconnect a connection. Retailers can be enabled or disabled too.

**Which tools have names that begin with "get"?**
The plugin includes ten: `get_account`, `get_connection`, `get_connection_activity`, `get_data_model`, `get_flow`, `get_metric`, `get_product`, `get_purchase`, `get_retailers` and `get_usage`.

**And which begin with "list"?**
It includes `list_connection_purchases`, `list_connections`, `list_flow_actions` and `list_flow_activity`. There is also a tool named simply `ask`.

**How can a user tell that a tool will alter something?**
The plugin labels such tools. Those that change the account carry a write action mark, and those that remove or overwrite something are marked as destructive.

**Whose data does an answer draw on?**
According to the plugin's listing, every answer is limited to the data and access settings of the user's own team.